**There's a question in the Claude Console, "Who reviews flagged cases?", with two choices. What does each one do?**

That setting is the switch for Anthropic Human Review on Claude Platform (the Claude API, set up in the Claude Console) workspaces that use Anthropic-managed storage, when the Console shows it.

- **Anthropic** turns Human Review on. A small, specialized team at Anthropic can then review what automated safety monitoring finds. That monitoring is the automated systems that look for patterns of misuse across many requests.
- **My organization** turns Human Review off.

A change can take up to 2 hours to apply. On a workspace that uses Enterprise Frontier Safeguards (EFS, in beta), which requires a bucket in your own cloud account, Anthropic Human Review is always off.